Sustaining a conversation for months and recovering safely from failure were two needs in a project where Claude kept a tomato plant alive for 100 days. Self-compacting context, meaning context that condenses itself, served the months-long conversation. Fail-safe recovery was the job of a background process called a guardian daemon. The system also used a sensor-to-actuator loop, linking what sensors measure to devices that act. This account of the design comes from "Claude and Sol the Trophy Tomato," a Code with Claude session.